**Keeping zero data retention when a Claude model requires 30 days**

*The Claude API told us "your organization or workspace must have data retention enabled." Is turning retention on the only way out, or can we stay on zero data retention?*

You have three routes that keep zero data retention:

- Use Enterprise Frontier Safeguards, provided your organization qualifies for it.
- If the model is Claude Opus 5.6, check whether your organization can become eligible under legacy zero data retention (Legacy ZDR).
- Switch to a model with no data retention requirement, such as Claude Opus 5.5.

The first two depend on your organization's eligibility. The route that gives up zero data retention is calling the model from a workspace with 30-day retention enabled, which applies to that workspace's requests to every model.